The operations lead at a data-notebook startup exports a month of Claude API traffic and finds four sources: nightly test runs by her own engineers, ordinary subscribers, subscribers on a no-retention plan, and one research group enrolled in an Anthropic program. She wants to know which of these must be registered separately with Anthropic.

The registration is a Claude Platform user profile, a record that lets Anthropic tell one end customer's requests apart from others. The requirement follows who the request is for:

- The engineers' test runs are the startup's own usage, so no profile is needed.
- Subscribers who get zero data retention (ZDR) from the startup on certain models require profiles.
- The group using an Anthropic program through the platform requires one.
- Ordinary subscribers require profiles if Anthropic has told the startup that its platform must use them.

If Anthropic hasn't said so, she asks the account team.